An e-commerce director at a home goods retailer has to justify the budget for an AI helper on the company's storefront. The finance team's question is whether such helpers have changed what customers actually buy.

Anthropic reported two figures in "Building commerce agents with Claude." According to Anthropic, retailers running shopping agents on Claude saw carts up to 35% larger and shoppers 60% more likely to complete a purchase. The director should quote them with care. Both are Anthropic's claims, and the cart figure is a ceiling, stated as "up to 35%," not a typical result. One number concerns the size of the cart and the other the likelihood of finishing the purchase. For the build itself, "A guide to the anatomy of effective commerce agents" covers architecture, latency and cost techniques, and eval practices.